**Reading or changing one federation rule in Go**

One path, /v1/organizations/federation_rules/{federation_rule_id}, serves both reading and changing a single federation rule of an organization; the HTTP verb separates the two. A GET retrieves the rule, which the Anthropic Go SDK exposes as `client.Organization.Federation.Rules.Get`. A POST modifies it, exposed as `client.Organization.Federation.Rules.Update` with an `anthropic.OrganizationFederationRuleUpdateParams` body. The returned value in both cases has type `*anthropic.FederationRule`.

```go
rule, err := client.Organization.Federation.Rules.Get(ctx, federationRuleID)

// body is an anthropic.OrganizationFederationRuleUpdateParams
updated, err := client.Organization.Federation.Rules.Update(ctx, federationRuleID, body)
```